The email-sequence skill in Anthropic's Marketing plugin structures its output in six parts. First is a sequence overview table with columns for number, subject line, purpose, timing, primary call to action (CTA) and condition. Full email drafts follow, then a text-based flow diagram showing the email flow, branching paths and exit points. Branching logic notes list all conditions, exits and suppressions. The last two parts are A/B test suggestions and metrics to track.